# Worked example: adding a Claude Code marketplace on a new Windows machine

Priya sets up a new Windows laptop and adds her team's plugin marketplace, a git-hosted catalog that Claude Code installs plugins from. She works in PowerShell and meets three errors in turn.

**First attempt.** Claude Code reports:

```text
Failed to clone marketplace repository: Command 'git' not found or is in an unsafe location (current directory)
```

Claude Code looks for `git` on the `PATH` and won't run a copy found only in the current directory. Priya installs Git for Windows so that `git` is on her `PATH`, opens a new terminal so that the change applies, confirms that `git --version` prints a version, and runs `marketplace add` again.

**Second attempt.** The clone uses SSH and stops with `SSH host key is not in your known_hosts file`. She has never connected to GitHub from this laptop, and Claude Code's `StrictHostKeyChecking=yes` setting rejects a host whose key she hasn't accepted. One manual connection lets her accept the fingerprint:

```shell
ssh -T git@github.com
```

Had the repository been public, adding the marketplace by its `https://` URL would have avoided SSH altogether.

**Third attempt.** On a slow connection, the clone ends with `Git clone timed out after 120s`. That is the default allowance for cloning a marketplace and for re-cloning it on update. The message hints at `CLAUDE_CODE_PLUGIN_GIT_TIMEOUT_MS`, whose value is in milliseconds:

```powershell
$env:CLAUDE_CODE_PLUGIN_GIT_TIMEOUT_MS = "300000"
```

She retries in that same PowerShell window, and the clone finishes within the five-minute limit.